Claude Managed Agents for Amazon Bedrock is the product for running agents on Amazon Bedrock. It has its own name and should not be mixed up with Claude in Amazon Bedrock, which is the way to make Messages API calls to Claude at `/anthropic/v1/messages` on the `bedrock-mantle` endpoint. When the goal on Bedrock is to run an agent, Claude Managed Agents for Amazon Bedrock is the one to look at.